# Pinning a plugin marketplace in Claude Desktop on 3P

A plugin marketplace is a catalog file, `marketplace.json`, that lists Claude plugins. Administrators of Claude Desktop on 3P add it as an entry in `allowedPluginMarketplaces`. A *pin* on that entry fixes exactly which version devices receive.

A git marketplace is pinned when `ref` holds a full 40-character commit SHA. A `url` marketplace, hosted over HTTPS, is pinned when `manifestSha256` holds the hex SHA-256 of `marketplace.json`. An unpinned git marketplace tracks the branch or tag named in `ref`, or the default branch when `ref` is absent.

## Why pins matter

When an entry's `installationPreference` is `"auto_install"` or `"required"`, its plugins arrive on every device without the user being asked, and their hooks and programs run there. With no pin, anyone able to change the marketplace, or whoever operates its server, chooses what runs on all devices. A pin lets the administrator approve each version first.

Some marketplaces need a pin before they install automatically. For others it is optional: a private git repository with a `"userGit"` or `"credentialHelper"` credential, and any git or `url` marketplace on a host outside Claude Desktop's list of public hosts. Claude Desktop regards an unlisted host as your organization's own server even if it is public, so pin entries on any host where outsiders can publish.

## Pinning from the app

From Claude Desktop 20.24353.0, the in-app configuration window can pin a git marketplace. Turning off **Sync automatically** writes the newest commit into `ref`, and turning it back on removes the pin. For a marketplace that needs a pin to install automatically, switching it off starts automatic installs, and switching it on stops them.